**I haven't used this chart before. The MCP tunnel pods have more than one container, so whose logs am I supposed to read?**

Two containers in the gateway pods of a Claude Enterprise MCP tunnel have logs to check, and each answers a different question. Read `tunnel-client` to learn whether Anthropic accepted the connect token, which shows up as `relay authenticated`. Read `mcp-proxy` to see completed requests to your MCP servers, logged as `request completed`. Select the pods with the label `app.kubernetes.io/component=gateway` and choose the container with `-c`:

```bash
kubectl -n mcp-tunnel logs -l app.kubernetes.io/component=gateway -c tunnel-client --prefix --tail=-1
kubectl -n mcp-tunnel logs -l app.kubernetes.io/component=gateway -c mcp-proxy --prefix --tail=-1 --since=2m
```

The second command covers the last 2 minutes only, so run it right after a test tool call.